**Q: Does pulling our platform's mark also cancel the EFS approval that a customer got directly from Anthropic? I don't want to break something they rely on elsewhere.**

It doesn't. When Anthropic has approved a customer's own application for Enterprise Frontier Safeguards (EFS), that approval continues after you remove your eligibility mark from their user profile on Claude Platform.

This changes how you read the status. The `programs.efs` field (`Programs.Efs` in C# and Go) normally empties once the mark is gone, but for this customer it can keep its value or regain it. The step that ends EFS through your platform is moving the customer's traffic off EFS, even while the field still shows a value.